**Decision guide: choosing a Claude model for a Claude API application**

The Claude API identifies each model by an ID that goes in the request's `model` field. Match the workload to a model first, and then confirm that your data retention setup allows it.

| Workload | Model | ID |
| --- | --- | --- |
| Most work, complex agentic coding included | Claude Opus 5.6 | `claude-opus-5-6` |
| The hardest long-running agentic and research tasks | Claude Fable 5.2 | `claude-fable-5-2` |
| Tasks that need speed and intelligence together | Claude Sonnet 5.6 | `claude-sonnet-5-6` |
| Fast, cost-effective tasks | Claude Haiku 5.5 | `claude-haiku-5-5` |

Start from Claude Opus 5.6, which is the recommended default. Claude Fable 5.2 is the step above it and costs 2x Claude Opus 5.6 pricing.

An existing codebase may name an earlier generation. The previous Opus model is Claude Opus 5.5 (`claude-opus-5-5`), the previous Sonnet model is Claude Sonnet 5.5 (`claude-sonnet-5-5`), and the previous Haiku model is Claude Haiku 4.5 (`claude-haiku-4-5-20251001`). The Haiku 4.5 ID is the only one of these seven that ends in a date.

Data retention is the second check. Among the seven models named here, Claude Opus 5.6 and Claude Fable 5.2 alone require 30-day data retention. Some organizations qualify to run those two with zero data retention (ZDR) instead. If your organization has a ZDR arrangement, or if you use a cloud platform, read the model-specific data retention requirements before you commit to a model. When a configuration falls short of those requirements, the Claude API returns a 400 error.